The Claude Platform release notes record what has changed in three parts of the Claude Platform: the Claude API, the client SDKs, and the Claude Console. Entries run in reverse chronological order, so the most recent change appears first. Two other Anthropic products keep their histories elsewhere. Release notes for Claude Apps are published in the Claude Help Center, and Claude Code's updates are listed in CHANGELOG.md in the `anthropics/claude-code` repository on GitHub.